Four actions by someone holding the admin role give a Claude Console organization a new admin secret. At `platform.claude.com/keys/admin-keys`, the admin clicks **Create admin key**, enters a name, chooses a key expiration and confirms with **Add**. The result is a Console Admin API key. If the Safety Cases API is available to the organization at that moment, the key is also able to read its Safety Cases and respond to them, with no opt-out. For that reason, restrict both key creation and key possession.